**Models with a 500K token context window in Claude chat**

Claude Fable 5, Claude Opus 4.8, Claude Opus 4.7, Claude Opus 4.6 and Claude Sonnet 4.6 have a context window of 500K tokens when used to chat with Claude on a paid plan (Pro, Max, Ultra, Team or Enterprise). A context window is the quantity of content, in tokens, that the model can ingest. The 500K value applies to chat specifically. The same five models have different sizes in Claude Code and Claude Cowork.